**Q: Implied vs realized vol in the LSEG Financial Analytics Plugin. Which command?**

Use `/analyze-option-vol`. It analyzes option volatility with the vol (volatility) surface, the Greeks and a comparison of implied vs realized volatility. For domain knowledge, the plugin provides the `option-vol-analysis` skill, whose topics are vol surface interpretation, the SABR model, Greeks and implied vs realized vol. This command is one of eight in the LSEG Financial Analytics Plugin, a partner-built plugin in Anthropic's anthropics/financial-services GitHub repository that works with LSEG financial data and analytics.